**Worked example: turning 47.8% into a progress bar in Claude Code's status line**

A status line script receives JSON from Claude Code on stdin and prints the text for the bar at the bottom of the interface. The context usage display combines three items: the model name, a 10-character progress bar, and the percentage from `context_window.used_percentage`. In a local session that field measures input tokens against your auto-compact window, or against `context_window_size` when auto-compact is off. Before v2.1.336 it was a percentage of `context_window_size`.

Suppose the field holds `47.8`. In Bash, with stdin stored in `input`:

```bash
PCT=$(echo "$input" | jq -r '.context_window.used_percentage // 0' | cut -d. -f1)
```

`cut` drops the decimal part and leaves `47`. Had the value been null, `// 0` would have supplied `0`. Filled blocks equal the percentage × 10 / 100 rounded down, so 47 yields 4 filled blocks (▓) and 6 empty ones (░). With that string in `BAR` and the model name in `MODEL`, `echo "[$MODEL] $BAR $PCT%"` ends in `▓▓▓▓░░░░░░ 47%`.

Python reaches the same result:

```python
#!/usr/bin/env python3
import json, sys

data = json.load(sys.stdin)
model = data['model']['display_name']
pct = int(data.get('context_window', {}).get('used_percentage', 0) or 0)

filled = pct * 10 // 100
bar = '▓' * filled + '░' * (10 - filled)
print(f"[{model}] {bar} {pct}%")
```

Here `json.load` reads and parses stdin in one step, `or 0` replaces a null, and `470 // 100` gives 4.

To install either version, save it under a name such as `~/.claude/statusline.sh` or `~/.claude/statusline.py`, run `chmod +x` on that file, and put its path in the `statusLine` entry of your Claude Code settings.